**Does Bling MCP only show stock for one warehouse at a time? That's what I'd been expecting.**

The plugin's listing in the Claude marketplace describes something wider. Under "Inventory Management," it says that Bling MCP lets you check real-time stock balances across warehouses. The same capability lets you identify items near stockout, meaning products that are close to running out. Bling MCP is the Model Context Protocol connector between a Bling ERP account and Claude, so these checks are requested from Claude in natural language. Among the tools that the listing names, the stock-related ones include `getStockBalance` and `createStock`.